COB/TPL (coordination of benefits and third-party liability) has no table of its own in the fraud-detection skill of Anthropic's anthropics/healthcare repository. It is encoded in the `enrollment` table. A second span for the same `bene_id` counts as other coverage when its `[effective_from, effective_to]` range overlaps the primary span and it carries a different `program`. One example is a `medicare` span alongside the payer's `medicaid` span. That second span is the other-coverage record that detector D21 scans for.